**Q: I wanted a tool-free Managed Agents session, so I overrode `tools` with an empty array. It worked for one agent and gave a 400 for another. What's different?**

Check whether the second agent has skills. In Claude Managed Agents (beta), clearing `tools` through `agent_with_overrides` (the per-session override form) returns a 400 error when the session's effective `skills`, meaning the value after overrides apply, is non-empty. Skills require the `read` tool. With no effective skills, either `null` or an empty array clears `tools`.

Since `skills` can always be cleared, this Python SDK value empties both lists:

```python
agent_override = {
    "type": "agent_with_overrides",
    "id": agent.id,
    "skills": [],
    "tools": [],
}
```

If the session should keep its skills, it also needs the `read` tool.